**Q: New to this. Are there rules for the name and URL I give when adding a claude.ai connector from the Claude Code terminal?**

Yes, `claude mcp add --web` checks both and stops if either fails.

The name has to be between 1 and 128 characters. If you see `The name must be 1 to 128 characters`, change it to meet the limits listed in that message.

The address has to start with `https://`, or you get `--web needs an https:// address`. A server that runs on `http://` can't be added with `--web`, so add it with `--transport http`.

The host name has to be in ASCII. The message `--web needs the host name in ASCII` shows the host name to use, so change your address to that one and run the command again.